When a graded on-call diagnosis scores badly, Anthropic's On-Call Kit places the blame on the playbook file behind it and expects a proposed change to that file, written as a diff. In the kit's words, "the finding is a proposed diff to that file — not just a note." This is the standing rule of the kit's replay evaluation, the playbook-grading procedure set out in `eval/replay.md`, and it applies on every run.